Coinbase chose Claude for its performance, multi-cloud flexibility, and security features, according to Anthropic's case study. Varsha Mahadevan, Senior Engineering Manager at Coinbase, explained the choice: "Claude outperformed all competitors in our internal tests, making it the top choice for our needs. Its performance and availability in AWS Bedrock and Google Cloud were key in our decision." The comparison with competitors is Coinbase's own, drawn from its internal testing.